An in-house lawyer at a packaging manufacturer wants a Delaware court to order a counterparty to perform its deal, and she needs the list of what must be proven. She runs `/claim-chart --civil`, the civil mode of the claim-chart skill in the litigation-legal plugin of Anthropic's claude-for-legal GitHub repository.

The skill's baseline for breach of contract has 4 elements: contract, performance, breach and damages, citing California pattern jury instruction CACI 303. Its Delaware formulation has 3: contractual obligation, breach and damages, with causation folded into breach, per *VLIW Tech., LLC v. Hewlett-Packard Co.*, 840 A.2d 606 (Del. 2003). Her remedy changes the list. When the claim seeks specific performance, the skill says Delaware adds what it calls a "5th element": no adequate remedy at law. The resulting chart is a draft for her review, not a legal conclusion.